**`client.beta.agents.archive`** archives an agent in the Anthropic TypeScript SDK's beta namespace. Given an agent ID and a parameters object, it calls POST /v1/agents/{agent_id}/archive and returns the `BetaManagedAgentsAgent`. The documented methods of `client.beta.agents` include no `delete`. That differs from `client.beta.environments` and `client.beta.sessions`, each of which has both `delete` and `archive`.

```ts
client.beta.agents.archive(agentID, { ...params })
// POST /v1/agents/{agent_id}/archive -> BetaManagedAgentsAgent
```